**`created_by.role_actor` and `created_by.root_user_actor`**

`created_by.role_actor` and `created_by.root_user_actor` are read-only nested attributes of `anthropic_beta_bedrock_agent`, a Managed Agents agent on Amazon Bedrock in the Anthropic Terraform provider. `role_actor` has two strings: `arn`, the IAM role's ARN, and `role_id`, the IAM role's unique ID. `root_user_actor` has just one string, `arn`, which is the root user's ARN.

```text
created_by.role_actor.arn
created_by.role_actor.role_id
created_by.root_user_actor.arn
```